When a Claude Enterprise organization assigns someone the task of connecting its own cloud key to the data Claude stores, that person's role matters. The task has to go to a Primary Owner or an Owner. With the key in place, Anthropic uses it to encrypt certain data at rest. This feature, which an eligible organization turns on through its Anthropic account team, is customer-managed encryption keys (CMEK).